Before writing any code, an engineer at a semiconductor manufacturer sketches where Claude's Slack configuration can live, so that her audit tool checks every place. Her first draft has two boxes, one for the channel and one for the workspace, and it misses a level.

Settings in the Claude Tag API (beta, Claude Enterprise organizations only) exist at three levels, from nearest to broadest:

1. The channel
2. The channel's workspace
3. The organization's Slack defaults

The Claude Tag documentation's term for such a level is a Claude Tag scope. Two kinds of channel can have one more level: a code channel, meaning a channel that was started from another channel, and a channel shared across an Enterprise Grid. Her tool should model three levels as the normal case and leave room for a fourth on those two channel types.